**A contractor had a setup token for our Claude Enterprise MCP tunnel. We killed the token when they left and nothing has landed in our inboxes since. Are we clean?**

Neither fact proves it. A setup token can be used to add a certificate authority (CA) to the tunnel, and Anthropic checks your proxy's server certificate against the tunnel's CAs. Once added, a CA stays trusted after you revoke the token that added it. Trust ends when an Owner revokes the CA itself.

A quiet inbox tells you nothing either, because Anthropic sends no email about a CA change. Watching for a CA that you didn't add is your organization's job. Open the tunnel's page in **Organization settings > Tunnels** and check whether every listed CA is one that your team can account for.